**Decide how much to end before you unlink**

Any unlink in Linked billing (Claude Platform OAuth, beta) halts new requests that bill the customer until a new approval's code is exchanged, so match the tool to the target. For a single known connection, revoke by `connection_id`. To clear everything your app has on a profile, even a connection newer than your stored IDs, send `user_profile_id`. In the Console, one app alone is handled from **Linked customers** on its **Overview** tab, while removal from every app, test apps too, is **Unlink** on the User profiles page.